Claude Models on Google Cloud (Anthropic managed) has these prerequisites for API calls:

- A Google Cloud project with an active subscription and an Anthropic organization whose setup is complete.
- The `roles/claude.user` IAM role, granted on the project to the identity that makes the calls.
- Application Default Credentials for that same identity.
- Your project ID and your workspace ID.
- The gcloud CLI, installed when you develop locally.